Readers of a bond relative value report from the LSEG Financial Analytics Plugin see the conclusion first: whether the bond is rich or cheap, along with the evidence that supports that assessment. The detailed tables come afterwards, namely the spread decomposition and the scenario tables. Claude is told to arrange the output this way by the output format instructions in the plugin's `/analyze-bond-rv` command, in the anthropics/financial-services GitHub repository.